**An outcome appears while your tool is still running**

Your code is midway through a custom tool call, has sent nothing, and a result for that call shows up on the stream. It came from elsewhere: either the server closed the call or one of the agent's scripts supplied it. Both can happen in Claude Managed Agents (beta) sessions with async tools, the mode in which scripts make tool calls while the agent keeps working. Had the result arrived after your own send, its call ID would leave the author unknown. In all of these cases, the event type is `user.custom_tool_result`.